MultiVI is the scvi-tools model that the scvi-tools skill in Anthropic's Bio-Research plugin sets up for multiome RNA+ATAC data. Its data preparation reference notes that RNA and ATAC can sit in separate AnnData objects or in MuData. For MuData, it reads the `.h5mu` file and registers it with `setup_mudata`:

```python
import mudata as md

mdata = md.read("multiome.h5mu")

scvi.model.MULTIVI.setup_mudata(
    mdata,
    rna_layer="counts",
    protein_layer=None,
    batch_key="batch",
    modalities={"rna": "rna", "accessibility": "atac"}
)
```